If responses from a Moderate-rated model, meaning Claude Opus 5.6 or Claude Fable 5.2, feel too slow, the current Claude lineup has two quicker options. For routing, extraction or classification at high volume, the model with the Fastest rating is Claude Haiku 5.5. For the best combination of speed and intelligence, the Fast-rated model is Claude Sonnet 5.6. A rating is relative to the lineup only, because thinking effort and the lengths of the prompt and the output determine how long a real request takes.